No error event, status `idle`, `stop_reason: requires_action`: on a self-hosted Claude Managed Agents environment, this combination can mean that the worker claimed a work item and failed it. A memory-store mount error is one possible cause. To get the work picked up again, send `user.interrupt`, which re-queues it so the next worker claim can take it. Interrupts aimed at `idle` sessions ordinarily change nothing, and this failed-claim situation is the exception.